Forward proxy settings are the network team's share of the work when a Claude Enterprise MCP tunnel stack reaches Anthropic through an HTTP forward proxy. The stack's setup component and tunnel client send their outbound connections through that proxy, which is separate from the stack's own `mcp-proxy`. Ask the network team to apply the required settings. One of them holds for every forward proxy, whether or not it intercepts TLS: the proxy must place neither a time limit nor a size limit on the connection.